**Q: Which error do I catch if remote sessions aren't switched on for my organization on the Claude API beta?**

Catch `remote_sessions_not_enabled`. The Claude API beta reference lists it under HTTP status 403 with the description "Remote sessions are not enabled for the organization." Checking for the status alone is not enough, because `ip_not_in_allowed_range` and `organization_mcp_servers_disabled` are also 403 errors.

The details object is `BetaRemoteSessionsNotEnabledErrorDetails`, and the code is its single field:

```json
{ "error_code": "remote_sessions_not_enabled" }
```